Forty developers at an insurance software vendor are about to get Claude Code, and the enablement manager has no training budget and no week when everyone is free. She had started drafting her own slide deck.

Claude Academy, at academy.claude.com, already hosts two courses she can share. Claude Code 101 is at https://academy.claude.com/courses/claude-code-101, and Claude Code in Action is at https://academy.claude.com/courses/claude-code-in-action. Both are free, which removes the budget problem, and both are self-paced, so each developer can work through them when time allows. Administrators can hand them out as onboarding resources to help developers get started with Claude Code. The manager can put the two links in her rollout announcement, next to the Claude Code Quickstart, which walks through a first session from install to working with a project.